Rebuilding an assistant turn from individual stream events is unnecessary in the Python SDK, even when the turn includes a conversation summary. With threshold compaction on (Claude Messages API, beta `compact-2026-01-12`, edit type `compact_20260112`), the client reads the accumulated message after its event loop and adds that message's content, `compaction` block included, to the history under the assistant role. The method that returns it is `stream.get_final_message()`, where `stream` comes from `client.beta.messages.stream`.

```python
# inside the `with ... as stream:` block, after the event loop
message = stream.get_final_message()
messages.append({"role": "assistant", "content": message.content})
```